**Q: Which stock and financial-performance charts does the initiating-coverage skill require?**

A: The chart index in Task 4 of the initiating-coverage skill, in the equity-research plugin of Anthropic's financial-services repository, lists nine required charts of this kind:

- chart_01: stock price performance over 12–24 months
- chart_02: revenue growth trajectory
- chart_03: revenue by product
- chart_04: revenue by geography
- chart_10: gross margin evolution
- chart_11: EBITDA (earnings before interest, taxes, depreciation and amortization) margin progression
- chart_12: free cash flow trend
- chart_13: operating metrics dashboard
- chart_14: scenario comparison across Bull, Base and Bear cases

Charts 03 and 04 also carry the `[MANDATORY]` tag, which marks them as two of the four charts that must be present. All nine count toward the 25 required charts.